An operations manager at a furniture distributor keeps losing answers somewhere between the company chat, email, the wiki and shared documents. She wants to know which part of Anthropic's enterprise-search plugin decides how one question becomes searches in all those places. That part is the search-strategy skill, kept in Anthropic's GitHub repository anthropics/knowledge-work-plugins at `enterprise-search/skills/search-strategy/SKILL.md`.

The skill describes its job as query decomposition and multi-source search orchestration. Decomposition means splitting a natural language question into targeted searches, one set for each source. The skill also translates each query into the syntax that the particular source understands, ranks the results by relevance, and covers two awkward cases: ambiguous questions, and fallback strategies for a source that is unavailable or returns nothing. The plugin is designed primarily for Cowork, Anthropic's agentic desktop application, and also works in Claude Code.